**We run on Claude Platform on AWS. Do I archive an environment with the same Bearer-key request as on api.anthropic.com?**

The documented AWS request is different: it goes to a regional AWS host and is signed with SigV4 using your AWS credentials, with the workspace ID sent in a header.

```bash
curl https://aws-external-anthropic.$AWS_REGION.api.aws/v1/environments/$ENVIRONMENT_ID/archive \
    -X POST \
    -H 'anthropic-version: 2026-10-21' \
    -H 'anthropic-beta: managed-agents-2026-04-01' \
    --aws-sigv4 "aws:amz:$AWS_REGION:aws-external-anthropic" \
    --user "$AWS_ACCESS_KEY_ID:$AWS_SECRET_ACCESS_KEY" \
    -H "x-amz-security-token: $AWS_SESSION_TOKEN" \
    -H "anthropic-workspace-id: $ANTHROPIC_AWS_WORKSPACE_ID"
```

The path of the beta Archive Environment endpoint, `/v1/environments/{environment_id}/archive`, stays the same, as do the version and beta headers. curl's `--aws-sigv4` and `--user` options do the signing, and the session token goes in `x-amz-security-token`. An environment archived this way cannot be used to create new sessions.